**Exercise: arrange three Python calls for a new EFS end customer**

*Setting.* A platform serving Claude to its own end customers has enrolled its project in Enterprise Frontier Safeguards (EFS), a beta called Preview on Google Cloud. An end customer has matched Anthropic's eligibility list. Three calls remain: send a message, create a user profile, retrieve the profile. Put them in order and choose a Python SDK client for each.

*Solution.* Creation is first, on `anthropic.Anthropic()`. One call makes the profile and marks it eligible, and it needs a beta:

```python
client = anthropic.Anthropic()

profile = client.beta.user_profiles.create(
    name="Example Co",
    policy_attestations={
        "efs_edc_20261119": {
            "type": "list",
            "eligibility_list_id": "elst_011CZkZEw1jJdr7oATSiWoB2",
        },
    },
    workspace_id=workspace_id,
    betas=["platform-efs-attestation-2026-11-05"],
)
```

Here `workspace_id` is the default workspace's ID. Retrieval follows on the same kind of client, with the stored ID:

```python
profile = client.user_profiles.retrieve(profile_id)
print(profile.programs)
```

Continue only when `programs.efs.status` is `active`. A `pending` status means looking again later, and `rejected` means this end customer can't use EFS. C# and Go spell the field `Programs.Efs.Status`.

The message is last and uses `AnthropicVertex`, which requires the SDK's Google Cloud support, the platform's project ID, and a region with a saved bucket:

```python
from anthropic import AnthropicVertex

client = AnthropicVertex(project_id=project_id, region="us")

message = client.messages.create(
    model="claude-fable-5-2",
    max_tokens=256,
    messages=[{"role": "user", "content": "Hello"}],
    user_profile_id=profile_id,
)
```

*Follow-up.* What does `user_profile_id` become in the HTTP request? The SDK uses it to set the `anthropic-user-profile-id` header. A platform that forwards its end customers' headers has to overwrite that header. This first message should be a test, checked against the bucket before real traffic starts.